`/etc/openshell/skills/policy_advisor.md` is NVIDIA OpenShell's policy advisor guide, which agents need in order to file policy proposals. The openshell-policy project in anthropics/claude-quickstarts found it missing on OpenShell 0.1.2 from both the workload container and the supervisor container of a sandbox created from a non-root image (user 1000). The project explains that `install_static_skills()` writes under `/` of whichever process runs it. Under the docker driver the workload runs non-root with no capabilities, so it could not create `/etc/openshell`, and no error was logged.